A backend developer has been told that she will own her team's first deployment of Anthropic's models on Google's cloud. She has no training budget, and her manager would like some proof that she finished whatever she studies.

Anthropic's Claude on Google Cloud page lists a complimentary certification course that suits her. The course teaches how to deploy Claude on Google Cloud from setup to production. It covers three skills: building agents, implementing tool use, and setting up RAG. Learners earn a certificate upon completion, which gives her something to show her manager, and because the course is complimentary, the missing budget is no obstacle. She can find it under "Training and resources" on that page, through the "Start learning" link.